If a vendor refuses to move on its AI terms, the legal team needs to know where the issue goes next, and routing for that case is one of four deliverables from a review in the ai-governance-legal plugin. The other three are a bottom line, an analysis of each term in turn, and recommended redlines to the contract. Together they form the specified output of the vendor-ai-review skill in Anthropic's claude-for-legal repository.